**Isn't there a dropdown in billing where I can flip my Claude Max subscription to another currency mid-month?**

A currency change on a Claude Pro, Max, or Ultra subscription bought on the web goes through cancellation and a fresh purchase, so it can't take effect partway through your term. It works in three steps:

1. Mark your plan to cancel at the end of its current term.
2. Wait until that term has ended.
3. Purchase a new Pro, Max, or Ultra plan.

The waiting step is required, and the new purchase comes only after the old term is over. The currency on the new plan is whatever currency, or choice of currencies, new subscribers in your region are offered.